**What can I count on for streamed refusals regardless of language? Writing a shared test plan.**

Two cases are identical across the Python, TypeScript, C#, Go, Java, PHP, and Ruby versions of Claude's client-side refusal fallback middleware (beta):

1. The refusal carries a credit token. The middleware retries it on a fallback model.
2. The refusal has no token and comes partway through the output. The middleware returns it to your code.

Put those in the shared plan. The third case, a tokenless refusal before any output, needs per-language tests: Python, Go, and PHP retry it, and the other four return it. In the five SDKs with a `betas` option (Python, TypeScript, C#, Java, Ruby), an empty list means refusals have no credit token.